**Q: I'm new to estimating and trying out the claude-for-manufacturing plugin. It drafted questions for my customer. What form do they take, and when does the inquiry start counting as waiting?**

The intake form contract has `customer-inquiry-intake` draft `open_questions` as sendable email text, not as a bullet list of field names.

The stale clock, which tracks an inquiry waiting on the customer, starts when the questions are recorded as sent. Two fields hold that record: `questions_sent_at`, a timestamp with zone, and `questions_sent_by`, a string. They say when and by whom the open questions went to the customer. Both are set when the estimator says they sent the questions, and both are required once Gate 1 of Chain 1, the plugin's RFQ-to-quote chain, has been passed.